Fifty million tokens read from the prompt cache cost $5 at $0.10 per million and $10 at $0.20 per million. Both prices exist among the Sonnet models that charge $2 for base input, $10 for output, $2.50 for 5-minute cache writes and $4 for 1-hour cache writes per million tokens. The $10 total, from a 0.1x multiplier on base input, is Claude Sonnet 5. The $5 total, from a 0.05x multiplier, is Claude Sonnet 5.6 or Claude Sonnet 5.5.